Sofia leads a web team split across macOS, Linux and WSL2. Having heard that square brackets in folder names can match more than intended, she hesitates before listing the project's `[user-id]` folder in the shared Claude Code settings.

Her entry is safe. In Claude Code's `sandbox.filesystem` lists, which set what sandboxed commands may read and write, a name like `[slug]` can also act as a pattern. Names such as `[user-id]` or `[post-id]` are different, because the character left of the hyphen sorts after the one on its right (`r` comes after `i`, `t` after `i`). The entry `./app/[user-id]` therefore covers only the directory with exactly that name, whichever list holds it and whichever platform runs it. Sofia writes it as is, with no trailing `/**`, and makes sure the directory exists before the sandboxed command starts.